# Questions and answers: directories and the Claude Code session picker

**What does the picker list when it first opens?**
The picker, opened with `claude --resume`, follows how Claude Code stores sessions: per project directory. By default you see sessions from the current worktree and sessions that started somewhere else but added the current directory with `/add-dir`. Background sessions from the current worktree are included and carry the mark `bg`.

**How do `/add-dir` and `/cd` differ for the picker?**
A session started elsewhere that added your directory with `/add-dir` is shown in this directory's default list. `/cd` moves the session: Claude Code relocates it to the new directory's project storage, and it appears in that directory's picker from then on.

**Can the list show more?**
Yes. `Ctrl+W` extends it to all worktrees of the repository, and `Ctrl+A` extends it to every project on this machine.

**I selected a session from a sibling worktree. Where does it run?**
A session from another worktree of the same repository resumes in place. When its own worktree has been removed, Claude Code resumes it in your current directory.

**I selected a session and it didn't open. Why?**
If it came from an unrelated project, Claude Code copied a `cd` and resume command to your clipboard, and running that command opens it.

**What if that unrelated project's directory is gone?**
Claude Code doesn't copy a `cd` command that would fail. It resumes the session in the directory you are in.